A developer sketching test questions for a customer-support prototype wants a long, structured document that sorts car insurance into clearly labeled categories. He opens the sample Acme Insurance manual in the `cost_optimization/assets` folder of the Claude Cookbooks and needs to know where those categories are defined.

They come first, in Section 1, "Coverage Types & Definitions". For the made-up insurer, it gives each auto coverage type a code and a subsection:

- 1.1 collision, `COV-COLL`
- 1.2 comprehensive, `COV-COMP`
- 1.3 liability, `COV-LIAB`
- 1.4 uninsured/underinsured motorist, `COV-UM` / `COV-UIM`
- 1.5 personal injury protection, `COV-PIP`
- 1.6 rental reimbursement, `COV-RENT`
- 1.7 full glass, `COV-GLASS`

The definitions draw boundaries he can ask about. In this fictional manual, for example, damage from an animal or a falling object falls under comprehensive, not collision.